**Self-check quiz: running a plugin audit with the Plugins API**

The questions assume a Claude Enterprise organization and an Enterprise Admin API key with `read:plugins`.

**1. A plugin's `updated_at` is unchanged since yesterday. Can its scan result be different?**
Yes. A change confined to `content_scan`, such as a verdict that arrives later, does not move the timestamp. Read `reach` and `content_scan` for all plugins on each run.

**2. How does the audit learn that a Git synchronization removed a plugin?**
It pages through `GET /v1/organizations/plugins?limit=100` until `next_page` is `null` and finds the plugin missing. No event is produced, and the same holds for removal through an account deletion.

**3. Every scanned plugin in tonight's response reads `scan_unavailable`. Should all be flagged?**
No. Scan results might be unavailable, so skip the `content_scan` tests for those plugins tonight and do not treat the reading as a scan change. A plugin is flagged if it reads this way when others do not, or for several runs in a row.

**4. The team adds the test "`reach` is not `contained`". What does it catch beyond `remote`?**
It adds `privileged`, `null` (unclassified) and any value introduced later. It still reads the stored value, which can understate an older version's reach.

**5. After a second optional test is added, the whole inventory is flagged. Why?**
The test for a `null` `content_scan` or `null` `content_scan.assessment` matches whenever no completed scan is reported. Where content scanning is off, that can be every plugin.

**6. Can any plugin be withdrawn reversibly while it is reviewed?**
Of the two ways to take a plugin from members, the reversible one is for organization-owned plugins. The other way is permanent.